**`MerchantBackend` methods**

`MerchantBackend`, defined in `merchant_agent/backend.py` of anthropics/commerce-agents, is the abstract class that a merchant agent deployment implements. Its 16 abstract methods split evenly:

- Reads (8): performance 3, catalog 2, inventory and order health 2, pricing 1.
- Change lifecycle (8): five `stage_*` methods, `get_pending_changes`, `apply_change` and `discard_change`.

The methods `execute_analysis_query`, `get_analysis_schema` and `get_merchant_context` have defaults.